**Q: Piping a script into `sh` isn't my style. What other ways exist to install Anthropic's `ant` CLI?**

Two alternatives are available for `ant`, the command-line tool for the Claude API. On macOS, Homebrew installs it:

```bash
brew install anthropics/tap/ant
```

You can also install from source with Go, provided you have Go 1.26.11 or later:

```bash
go install github.com/anthropics/anthropic-cli/v2/cmd/ant@latest
```

Note the `v2` segment in the module path. The Go route places the binary in `$(go env GOPATH)/bin`, and that directory has to be added to your `PATH` if it isn't there yet. With either method done, `ant auth login` signs you in through your browser.